**Someone changed how seats get assigned through SSO. Can the Compliance API show me whether it was on before?**

Yes. Query the Compliance API activity feed with `GET /v1/compliance/activities` and look for activities of type `org_sso_seat_tier_assignment_toggled`, which are recorded when an organization's SSO seat tier assignment is toggled. The boolean `enabled` gives the state after the change. The earlier state is in `previous_enabled`, but that field is optional and can be null, so your code shouldn't assume it's always there. When both are present, `previous_enabled: false` with `enabled: true` means the setting was switched on.

```
GET /v1/compliance/activities?activity_types[]=org_sso_seat_tier_assignment_toggled
```